**Q: I'm new to all this. If I give a coding agent a one-line feature request, what does it actually do with it?**

Anthropic's article on the key benefits of agentic coding, which covers AI agents like Claude Code that carry out whole tasks autonomously, walks through one example. A developer describes the requirement "add pagination to the user listing API." According to the article, the agent does more than suggest snippets. It finds the relevant endpoint and analyzes how it is currently implemented. It then adds pagination logic that follows the project's own patterns, updates the related tests, and ensures the changes integrate properly with the existing database queries.